**Making a correction once instead of twice**

A shared voice profile exists so that an owner who corrects a draft never has to repeat that correction. To make this work, Claude is instructed to treat each owner edit as data, ask about the reason when it isn't clear, and add it to the profile. One sample entry records cutting "Sorry for the slow reply" from routine answers. The instruction belongs to the inbox-manager skill, whose reply-drafting reference says it generates more owner edits than any other skill in Anthropic's Small Business plugin.